**Q: For years my extraction trick has been `tool_choice` of type `any` so Claude always returns JSON arguments. Why does Claude Opus 5.5 reject it?**

Claude Opus 5.5 returns a 400 for `tool_choice` of type `any` or `tool`, the two types that force a tool call. The same holds for Claude Opus 5.6, Claude Sonnet 5.6, Claude Sonnet 5.5, Claude Fable 5.2, Claude Fable 5.1, Claude Mythos 5.2 and Claude Mythos 5.1.

One fix is automatic tool choice, with the tool named in your prompt:

```json
"tool_choice": {"type": "auto"}
```

Add `strict: true` when you need arguments that are valid against the schema. The other fix is structured outputs, which suits your case because the JSON is what you're after.